**Compare config across levels**, selected on the **Config** page of the Claude for Government admin portal, shows each level's value for a chosen member along with the value that applies to them. It is the place to look when members are asked to sign in more often than intended. Choose a member and check which level set their **Session idle timeout** (inactivity before sign-out) and their **Maximum session length** (longest time signed in, even while active).